Two lookup functions are finished in Daniel's Rust project for a farm cooperative, but nothing yet states what the program is called, which release it is, or that it offers callable functions at all.

A Model Context Protocol (MCP) server built on the Rust `rmcp` crate declares its name, version and capabilities by implementing the `ServerHandler` trait. Its `get_info` method returns a `ServerConfig`. The MCP Rust weather server tutorial (revision 2026-07-28) does it like this:

```rust
#[tool_handler(router = self.tool_router)]
impl ServerHandler for Weather {
    fn get_info(&self) -> ServerConfig {
        let mut info = ServerConfig::default();
        info.server_info = Implementation::new("weather", "1.0.0");
        info.capabilities = ServerCapabilities::builder().enable_tools().build();
        info
    }
}
```

`Weather` is the server struct, and `tool_router` is its `ToolRouter<Weather>` field. `server_info` carries the name and version, while `enable_tools()` declares the tools capability, meaning functions the LLM can call with user approval. Daniel substitutes his own struct, name and version.